A recruiting tool uses a lead agent that hands résumé screening and interview scheduling to helpers. Recruiters want a simple log of who asked whom for what, and what came back.

Two events on the primary thread of a Claude Managed Agents (beta) session supply that log. The primary thread is the session-level stream at `/v1/sessions/{session_id}/events/stream`, and subagents are the helpers working in child threads.

When the primary thread's agent sends a subagent a task or a follow-up, the stream carries `agent.thread_message_sent` with `to_session_thread_id`, `to_agent_name` and `content`. When a subagent sends back a report or a question, it carries `agent.thread_message_received` with `from_session_thread_id`, `from_agent_name` and `content`.

The tool can show the agent name as the row label and `content` as the body. Grouping rows by thread ID keeps conversations apart, since the primary agent can call several copies of one subagent, each in its own thread.